To configure Tribe AI's Brand Voice plugin for a particular project, you record the company name, the enabled platforms and the places where brand materials are known to be kept. Those details belong in a file named `.claude/brand-voice.local.md` inside the project. You don't write that file from scratch, because this Claude Cowork plugin, published in anthropics/knowledge-work-plugins, provides a template to copy:

```
settings/
└── brand-voice.local.md.example             # Per-project settings template
```